# Troubleshooting the multi-turn tool loop in MCP sampling

This entry covers servers that use tool-enabled sampling under Model Context Protocol (MCP) version `2026-07-28`. Sampling lets a server request LLM output through a client, and tools may be offered only to clients that declare `sampling.tools`. The feature is deprecated in this version; new implementations SHOULD NOT adopt it.

**The server expected an answer but received no text.** Read `stopReason`. The value `"toolUse"` means that the LLM is requesting tool calls. The final text response arrives with `"endTurn"`, as an assistant message whose `content` has `type: "text"`. The server then processes it and may continue the conversation.

**The server handles one round of tools and then fails.** A response to tool results might contain new tool uses. The typical pattern is a loop: execute the requested tools, send a fresh `sampling/createMessage` with the results appended, read the reply, and repeat as often as necessary.

**The loop keeps running.** A server might cap the number of iterations. On the last permitted round it can, for example, force a final result by sending:

```json
"toolChoice": { "mode": "none" }
```

**Results are not paired with their calls.** Compare identifiers. The `toolUseId` of each `tool_result` block has to equal the `id` of the `tool_use` block that it answers. Also check that the blocks sit in a message with `role: "user"` and that `content` is an array:

```json
{
  "type": "tool_result",
  "toolUseId": "call_abc123",
  "content": [{ "type": "text", "text": "Weather in Paris: 18°C, partly cloudy" }]
}
```